A cut of 90%+ in context usage is the figure that the Claude Cookbook recipe "Tool search with embeddings" (November 24, 2025) gives for not front-loading tools. Presenting 19+ tool definitions at the start fills thousands of tokens of Claude's context. The saving comes from replacing them in the initial context with a single definition for a tool that finds other tools when they are needed. That tool is `tool_search`, and the approach is the tool search pattern.